The Paidsync connector is part of the Meta Ads Skills by PaidSync.ai plugin on the Claude marketplace, and it connects to `mcp.paidsync.ai`. It ships alongside the plugin's skills for Facebook and Instagram ads. The connector is what lets those skills work live; the plugin's other route is to work from the user's Ads Manager exports.